Auditing a ten-sheet financial model might involve six to ten Claude agents at once, each checking a different tab for errors, structural issues, and missing data. These helpers, called sub-agents, are spun off when a user requests an audit of a complex workbook; they explore the sheets in parallel and report their findings to a main agent, much as Claude Code operates. This multi-agent architecture, which can have 10+ sub-agents running simultaneously, belongs to Shortcut, the spreadsheet tool made by Fundamental Research Labs.